**Q: I've used the Claude API for a while. What version and beta headers go with the Claude Tag call that updates a Slack workspace?**

The beta Update Slack Workspace endpoint, `POST /v1/organizations/claude_tag/slack_workspaces/{id}`, accepts two optional headers: `anthropic-version`, a string, and `anthropic-beta`, an array of `AnthropicBeta` values. Anthropic's example request for this endpoint sends these values:

```bash
-H 'anthropic-version: 2026-10-21' \
-H 'anthropic-beta: experimental-claude-tag-2026-10-21' \
```

Both are marked optional for this endpoint, but the example includes them, so `2026-10-21` and `experimental-claude-tag-2026-10-21` are the values to copy when you follow it. The same example request also sends `Content-Type: application/json` and passes the API key as `Authorization: Bearer $ANTHROPIC_API_KEY`.